# Limiting a Stop hook to one nudge per turn

After a Stop hook blocks Claude from finishing, Claude Code runs the hook again, so a script that should nudge just once each turn has to recognize the repeat call. The reference commit-and-push script for self-hosted runners (a Team and Enterprise public beta) does it with a string match on its stdin payload:

```sh
in=$(cat); case "$in" in *'"stop_hook_active":true'*) exit 0 ;; esac
```

Because the pattern has no space after the colon, it works only with the compact JSON that the harness emits; jq is the whitespace-tolerant option. The payload field that marks the re-invocation is `stop_hook_active`.